**Chatty question, sorry: I've got a default `anthropic` block plus an aliased admin one, running from my laptop. I've never made an `ant` profile called `default`. What do I run before planning?**

Run `ant auth login --profile default`. At a terminal, the unaliased block of Anthropic's Terraform provider uses whichever `ant` profile is active, and next to an aliased admin block that active profile should be a workspace login. Logging in makes the new profile the active one.

Once a `default` profile exists, the command is `ant profile activate default` instead, which you'll need after any admin login. Also unset `ANTHROPIC_API_KEY` if your shell exports it, since a variable earlier in the credential lookup order wins over a login.